**Q: My agent gets a tool result back and charges ahead. Can a prompt influence how Claude reasons in the middle of a task, or just at the start?**

Both. On Claude models with adaptive thinking (Claude 4.6 and later models and Claude Mythos Preview), your prompt can steer the thinking that happens before Claude responds and the thinking that happens between tool calls, which is called interleaved thinking. For your case, ask Claude to evaluate what the tool returned, plan from it, and only then act:

```text
After receiving tool results, carefully reflect on their quality and determine optimal
next steps before proceeding. Use your thinking to plan and iterate based on this new
information, and then take the best next action.
```